# Troubleshooting: Taking the Claude Enterprise Rollout Course Without Owner Access

**Situation.** You want to take the Claude Academy course "Deploying Claude Enterprise with Confidence," but you lack Owner access to your company's Claude Enterprise organization. You are unsure whether you can start or complete the course.

**Why the question comes up.** The course is built around five decisions: Structure & Identity, Access, Governance, Spend, and Visibility. All five are organization-wide settings, and they take Owner-level access. Someone who has that access can work along in their own organization while going through the lessons.

**Answer.** Go ahead and take the course. Owner access is helpful for working along, but finishing the course doesn't require it.

**What you can still see.** The lessons use a fictional company named Pluto as their example throughout. Every one of the five decisions is shown on Pluto first, so you see each decision on a concrete organization even when you can't make the setting yourself.

**What stays out of reach.** The access requirement for the settings remains in force. Making the five decisions in a real Claude Enterprise organization takes Owner-level access, whether or not you have completed the lessons.

**Related concern: no experience.** Newcomers can take the course too, since it assumes no prior exposure.